The teaching context document is a reusable document that participants learn to build in "AI Fluency for educators", a Claude Academy course. It captures three things about an educator's situation: their pedagogical values, their constraints, and their student profile. The course also teaches participants to create materials through AI collaboration grounded in this established context.